The openshell-policy quickstart, at `managed-agents/self-hosted-sandboxes/openshell-policy` in Anthropic's claude-quickstarts repository, is released under the MIT license like the rest of that repository, with the terms in `LICENSE`. It also includes NVIDIA OpenShell material, and that material stays under the Apache License 2.0. The quickstart's `NOTICE` file records this.